A front-end engineer wants to show the results of an example agent's cash calculator on a small dashboard, so he needs to know the format that comes back and what each value is called. The calculator is `simple_calculation.py`, the runway and burn rate script of the Chief of Staff agent in Anthropic's claude-cookbooks repository.

According to the agent's CLAUDE.md context file, the script outputs JSON with five fields:

- `monthly_burn`
- `runway_months`
- `total_runway_dollars`
- `quarterly_burn`
- `burn_rate_daily`

Three of the names refer to burn, the rate of spending, by month, quarter and day. The other two refer to runway, in months and in dollars. To see actual output before wiring up the dashboard, he can run the example call from CLAUDE.md, which passes the total runway first and the monthly burn second:

```bash
python scripts/simple_calculation.py 10000000 500000
```